# Code review: replaying a search conversation and printing citations (Claude API, Python SDK)

The change under review sends `claude-opus-5-6` a Messages API conversation with two `search_result` blocks, which are retrieved documents that Claude can cite. One is pre-fetched and the other comes from a custom `search_knowledge_base` tool. The submitted final message was:

```python
{"role": "user", "content": [pricing_result]}
```

**Comment 1: wrap the tool's result.** The `client.messages.create` call should pass the tool in `tools` and contain three messages: a user turn with the pre-fetched result and the question, an assistant turn with a `tool_use` block, and a user turn with a `tool_result`. The third message needs the `tool_result` wrapper, and its `tool_use_id` has to repeat the `id` of the `tool_use` block. The typed params in `anthropic.types` express the nesting:

```python
from anthropic.types import (
    SearchResultBlockParam, TextBlockParam,
    ToolResultBlockParam, ToolUseBlockParam,
)

call = ToolUseBlockParam(
    type="tool_use", id="toolu_01A09q90qw90lq917835lq9",
    name="search_knowledge_base",
    input={"query": "Acme Dashboard pricing plans"},
)

answer = ToolResultBlockParam(
    type="tool_result",
    tool_use_id="toolu_01A09q90qw90lq917835lq9",
    content=[
        SearchResultBlockParam(
            type="search_result",
            source="https://docs.company.com/pricing",
            title="Pricing Plans",
            content=[TextBlockParam(type="text",
                text="Acme Dashboard is available on the Starter plan at $10 per user per month.")],
            citations={"enabled": True},
        )
    ],
)
```

**Comment 2: enable citations on both results.** The pre-fetched result also needs `citations={"enabled": True}`. Citations are off by default, and mixed settings cause an error.

**Comment 3: do not assume that every text block is cited.** The renderer read the `citations` key on each response block. A cited reply is split across multiple `text` blocks. Those based on a search result hold `search_result_location` objects with that result's `source` and `title`, while linking phrases may lack the field altogether. For blocks handled as JSON dictionaries, this loop covers both cases:

```python
for block in text_blocks:
    print(block["text"])
    for c in block.get("citations") or []:
        print(c["title"], c["source"])
```